`ANTHROPIC_AUTH_TOKEN` takes over from an existing claude.ai login as soon as it is set. For a Claude Code user who is signed in to claude.ai and configures an LLM gateway for the CLI or the VS Code extension, setting the gateway variables with this token completes the switch. No approval or other follow-up step is needed, unlike with `ANTHROPIC_API_KEY`, which must be approved first.